# Decision guide: which List Credentials call fits which platform

List Credentials, the beta endpoint that lists the credentials in one vault, is reached through a different URL and a different form of authentication on each of three platforms.

**On the Claude API**, the host is `api.anthropic.com` and an API key travels as a bearer token:

```bash
curl https://api.anthropic.com/v1/vaults/$VAULT_ID/credentials \
    -H 'anthropic-version: 2026-10-21' \
    -H 'anthropic-beta: managed-agents-2026-04-01' \
    -H "Authorization: Bearer $ANTHROPIC_API_KEY"
```

**On Claude Platform on AWS**, the host contains the AWS region: `https://aws-external-anthropic.$AWS_REGION.api.aws/v1/vaults/$VAULT_ID/credentials`. The request is signed with SigV4, the AWS request-signing scheme, through the curl options `--aws-sigv4 "aws:amz:$AWS_REGION:aws-external-anthropic"` and `--user "$AWS_ACCESS_KEY_ID:$AWS_SECRET_ACCESS_KEY"`. Two more headers go with it: `x-amz-security-token: $AWS_SESSION_TOKEN` and `anthropic-workspace-id: $ANTHROPIC_AWS_WORKSPACE_ID`.

**On Google Cloud (Anthropic managed)**, the project and workspace are part of the URL: `https://claude.googleapis.com/v1/projects/$ANTHROPIC_GOOGLE_CLOUD_PROJECT/locations/global/workspaces/$ANTHROPIC_GOOGLE_CLOUD_WORKSPACE_ID/invoke/v1/vaults/$VAULT_ID/credentials`. The bearer token comes from gcloud, as in `Authorization: Bearer $(gcloud auth application-default print-access-token)`.

| Platform | Authentication | Workspace named in |
|---|---|---|
| Claude API | Bearer API key | Not named in the example call |
| Claude Platform on AWS | SigV4 and session token | `anthropic-workspace-id` header |
| Google Cloud (Anthropic managed) | Bearer gcloud access token | URL path |

All three example calls send `anthropic-version: 2026-10-21` and `anthropic-beta: managed-agents-2026-04-01`. The endpoint defines three headers, each of them optional: `anthropic-version` takes a string, `anthropic-beta` takes an array of beta names, and `anthropic-workspace-id` takes a string.